Design variants and an estimating model can be created as new documents in Fusion by Claude for Manufacturing, while existing Fusion documents are never modified. Only `design-space-explore` and the design step of `rfq-to-quote` do this. According to `approval-gates.md`, the plugin's shared approval file, creating such documents is not a write to a record. The file describes it as a single narrow exception to the write guard, which bars skills from writing to Fusion and other named systems unless a `custom-connector` engagement granted a path.